**Aborting a stalled connection in Claude Code: early and late cases**

A stalled-connection abort is what Claude Code does when the countdown in its `Waiting for API response` banner runs out. An early abort comes before Claude has completed a block of text or a tool call, or has started one after finishing its thinking. In that case Claude Code either retries the request or ends the turn with an error. A late abort comes after Claude finished the response, and Claude Code then ends the turn normally.